Agent deletion and agent archiving both end a Claude Managed Agents (beta) scheduled deployment that uses the agent, and they differ in timing. On archiving, the deployment is archived automatically within that same operation. On deletion, the deployment is archived later, when the next scheduled cron trigger detects that the agent is missing. The archived state is terminal, so the deployment can no longer be modified. Neither path records a deployment run, and no more sessions are created.